Writing, spotting, keeping and exporting feedback each get one control in a diff review playground. To write, the user clicks a diff line and a textarea opens underneath. To spot commented lines, the user looks for a badge. Keeping or dropping a comment is done with Save or Cancel in the comment box, and a prompt panel button sends every comment to the clipboard. These four controls are specified by the playground skill's diff review template in the GitHub repository anthropics/claude-plugins-official.